Changing a simple string at Brex once required a content designer to file a ticket and then wait until an engineer handled it. By October 2025, Senior Content Designer Andy Reed was opening his own pull requests instead. He told Anthropic that he didn't know how he would have finished even half of his past month's work without the tool that made this possible, which was Claude Code, the agentic coding solution from Anthropic.